# Contributor Guide: Adding an Agent Skill to This Repository

Our agents run on Claude Managed Agents (beta `managed-agents-2026-04-01`). Their sessions mount this repository through a `github_repository` resource, and the platform picks up skills, which are folders of instructions and supporting files, from the repository itself.

## Where the file goes

Create one directory per skill at the repository root:

```text
.claude/skills/<skill-name>/SKILL.md
```

Write `SKILL.md` in the same format as an uploaded custom skill.

## Layouts that reviewers will send back

The platform's scan does not discover these:

- `.claude/skills/SKILL.md`, because the file has no directory of its own.
- `.claude/skills/tools/code-review/SKILL.md`, because it sits more than one level down.
- A `skills/` directory outside `.claude`, because only the root `.claude/skills` directory is scanned.
- A `.claude/skills` directory inside a package subdirectory. Such skills can still surface when the agent reads files under that subtree, but the scan does not find them.

## Testing a change

Use a cloud sandbox. Self-hosted sandboxes don't support `github_repository` resources and cannot load repository skills.

Start a fresh session after each push. The repository is scanned a single time, when the session begins, and a session that is already running ignores later commits.

## Why skill changes get a careful review

The platform treats these files as agent instructions and loads them at session start without any review step of its own. Whatever is merged into `.claude/skills/` and checked out by a session becomes available to the agent, so our pull request review is where skill text gets read by a person. The same reasoning governs other repositories: mount one on a session only if you trust it.